**Is there a way to hook Port up to Claude so it can see our software catalog?**

Yes. The Claude marketplace lists a plugin called Port IO, at claude.com/marketplace/plugins/port-io, which connects Port's context lake and software catalog directly to Claude. Its tagline is "Search your context lake and safely run actions," and the two halves describe its two jobs: looking things up in Port and carrying out actions there. The listing page offers an "Add to Claude" link. Once connected, according to the listing, Claude can be asked about services, dependencies and ownership in natural language.